How long can you count on the state inside an agent's sandbox being kept? Take the moment the sandbox was created and add 30 days. That is the rule Claude Managed Agents (beta) applies to sandbox state. For example, a sandbox created 25 days ago has 5 days of its retention period left, because creation time is the starting point.